To add cobrowsing to a customer-facing web page, a developer puts a `<script type="module">` snippet inside the `<head>` tag. The snippet fetches a script from Zoom's CDN, with the SDK Key inserted into the path:

```
https://us01-zcb.zoom.us/static/resource/sdk/${ZOOM_SDK_KEY}/js/2.13.2
```

It also sets up a global on `window` whose stub `init` function stores its arguments in `ZoomCobrowseSDKInitArgs`. That global is `ZoomCobrowseSDK`, and this is how the Zoom plugin's cobrowse guide loads the Zoom Cobrowse SDK on the customer side.